**Q: We're filling in the Binder Gauntlet use case template, but so far we only plan to try the sample target. How specific should we be about targets?**

Anthropic's Binder Gauntlet guide (anthropics/life-sciences) advises replacing every bracketed item and naming the target classes you actually work on. Its reason is that a reviewer reads the phrase "named targets in our discovery portfolio" together with that list. The bracketed examples in the template are immune-checkpoint receptors, cytokines and their receptors, and enzymes. If your first runs use only the guide's public sample target, you can add this sentence: "Initial evaluation uses public PD-L1 structures that the guide's sample script fetches from the Protein Data Bank."